**Q: Skills kick in automatically in Claude Code, so how do I tell if one actually got used?**

Watch the terminal. When Claude matches a skill to your request, Claude Code shows the skill loading there. Matching works by comparing your request with the `description` field in each skill's `SKILL.md` frontmatter. For example, say you have this skill:

```yaml
---
name: pr-review
description: Reviews pull requests for code quality. Use when reviewing PRs or checking code changes.
---
```

Ask Claude to review a pull request, and when Claude matches that request to `pr-review`, you see the skill load in the terminal.